**Q: What's the "tier" label next to each MCP SDK based on? Popularity?**

The label rests on three stated criteria, and popularity isn't among them. The official Model Context Protocol (MCP) SDKs are classified into tiers based on feature completeness, protocol support, and maintenance commitment. In the 2026-07-28 MCP documentation, the ten official SDKs fall into Tier 1, Tier 2 or Tier 3: Python and Rust are Tier 1, for example, Java is Tier 2, and Kotlin is Tier 3. MCP's SDK Tiering System gives the details of what each tier means. Whatever the tier, every official SDK can create MCP servers and build MCP clients.